**Q: Suppose the coordinator in a redesigned Claude project hands one thread a really big job. Can the thread break it down any further?**

It can. Redesigned Claude projects, which Anthropic launched in beta in Claude Code on September 17, 2026, use a coordinator to direct work and threads to carry it out. Each thread can split its delegated work into pieces when needed, using subagents, loops and workflows. The purpose is speed: large assignments finish faster. Work in a project can therefore be divided twice, first when Claude delegates it across threads and again inside an individual thread.